Grace maintains IAM roles for a retailer with buckets on both S3 and Google Cloud. She wants to know which edition of Anthropic's setup template each bucket's role names match, and one lookup returns a value while another returns null.

The attribute she is reading is `setup_template_version` (String), a read-only field of the `anthropic_beta_external_storage` data source in the Anthropic Terraform provider (public beta). It is the version of Anthropic's setup template whose IAM role names the External Storage was found to use at activation, the step in which Anthropic checks the bucket.

It is null if no version was recorded, as for storage not yet activated or not on S3. That explains Grace's Google Cloud bucket, which is not on S3. An S3 bucket whose storage hasn't been activated yet would show null too.